**Is Enterprise Frontier Safeguards generally available yet, and is there a separate contract for it?**
*Procurement asked me which paperwork governs it.*

Enterprise Frontier Safeguards (EFS) is still a beta feature, so describe it that way to procurement. It is offered under the agreement your company has with Anthropic. Examples of such an agreement include the Internal use only terms, the Commercial Terms of Service (anthropic.com/legal/commercial-terms) and the Service Specific Terms (anthropic.com/legal/service-specific-terms). Hand those documents to whoever reviews vendor terms. Getting access to EFS also requires your organization to accept the EFS terms, and that acceptance changes some organization settings, so the review belongs before that step.